An estimate of how well a treatment works under ideal adherence comes from the participants who followed the protocol closely. The clinical-trial-protocol skill in Anthropic's anthropics/healthcare repository selects them by three criteria: a threshold share of planned doses received, such as at least 80%; every required efficacy assessment completed; and no major protocol deviation affecting efficacy, with "major" spelled out in the protocol. The resulting group serves as a supportive efficacy analysis, not the primary one, and is named the Per-Protocol (PP) population.